What address should go in the connector form? A developer at a museum almost pastes the internal address of the collections MCP server, but a connector for a server behind a Claude Enterprise MCP tunnel uses a URL built from three parts:

1. The route name for that server.
2. The tunnel domain, shown on the tunnel's page in claude.ai.
3. The server's path.

Joined together, they look like this:

```
https://docs.abc123.tunnel.anthropic.com/mcp
```

Here `docs` is the route name, `abc123.tunnel.anthropic.com` is the tunnel domain, and `/mcp` is the path. The museum's developer substitutes the collections route name, copies the domain from the tunnel's page, and appends the path that the server uses. An Owner of the organization then enters that URL when adding the custom connector.